`placement: "full"` and `autoFocus` on `Client` are two additions for mods in Claude Code 2.1.334. Together they let a mod's pane fill the terminal when Claude Code is in fullscreen mode, and the pane stays that way until the user presses Esc. The mod's `Client` takes keys from the start. The placement value is written like this:

```
placement: "full"
```